`serverTools`, which configures web search, web fetch and code execution in the beta Claude for Foundation Models Swift package, belongs to `ClaudeLanguageModel`. It is not set on `LanguageModelSession`, because that type is Apple's. As a result the tool set travels with the model instance, and conversations that need different server-tool sets require multiple `ClaudeLanguageModel` instances.